**Decision guide for Team and Enterprise admins: skills from MCP servers**

Skills over MCP is the Claude feature through which a connected MCP server can give Claude skills in addition to its tools. A skill is a set of instructions for doing a task well. Organizations on Claude's Team and Enterprise plans have a choice to make about this feature, and the Claude changelog attaches a date to it: January 21, 2027.

*Where the organization starts.* At general availability, the feature is off by default on Team and Enterprise plans.

*If the organization wants the feature before January 21, 2027:* it can turn the feature on itself. Once it is on, an MCP server that a member connects can pass skills to Claude alongside its tools.

*If the organization is content to wait:* the default changes on its own. According to the changelog, the feature turns on by default on January 21, 2027 for eligible Team and Enterprise members. That condition matters, because the change is stated for eligible members and not for every member.

*If the organization wants the feature to stay off:* an admin needs to act ahead of the date. The changelog says admins can keep it off by changing two settings before January 21, 2027. An organization that takes no action should expect the feature to turn on for its eligible members on that day.